A company that already has an Anthropic organization still gets a new, separate one when it sets up Claude Models on Google Cloud (Anthropic managed), because setup creates an organization for the Google Cloud project. Every caller of the service must have one identifier from it, a value beginning with `wrkspc_`. That value is the ID of the one workspace the organization starts with, named the Default Workspace.